**Q: Informatica plugin for Claude: what can it search for?**

Five kinds of things, according to its listing in the Claude marketplace: tables, columns, files, glossary terms and policies. The search runs across the enterprise catalog in Informatica Intelligent Data Management Cloud (IDMC). The first three are data assets, while the last two cover business definitions and the rules that govern data use. One of the listing's sample requests, "Find certified tables with customer revenue data and tell me who owns them", shows a search for tables. Another asks what "active subscriber" means, which is a glossary lookup. To run these searches you need an IDMC tenant and the Informatica Catalog Discovery connector.